Priya's agent app can roll back its own file edits without her ever touching an environment variable. She is now writing a shell script that does the same rollback through `claude -p`, and she assumes that it needs no extra setup either.

That assumption is wrong. Her app uses file checkpointing, the Claude Agent SDK feature that backs up files before the Write, Edit or NotebookEdit tools modify them, and the SDK enables checkpointing for her. Running the Claude Code CLI directly with `claude -p` is different: she must set the `CLAUDE_CODE_ENABLE_SDK_FILE_CHECKPOINTING` environment variable herself, for example to `true` at the front of the command.

```bash
CLAUDE_CODE_ENABLE_SDK_FILE_CHECKPOINTING=true claude -p --resume <session-id> --rewind-files <checkpoint-uuid>
```

Her script fills in the session ID and the checkpoint UUID (the UUID of a prompt that started a turn) captured during the agent run.